Sheet-music transcription is slow work, and a developer at a music-publishing startup has built an elaborate safety net. A script copies the agent's half-finished scores out every few minutes in case the spending limit kills the job.

Hitting the limit does not kill anything. When a Claude Managed Agents (beta) session reaches its budget, the hard spend ceiling set at creation, it goes idle with a `stop_reason` of `budget_reached`. It is not terminated, and its history and sandbox are preserved like those of any other idle session.

To continue, the developer updates the session to change or remove the budget, and the work that the budget paused resumes automatically. A new cap must be strictly greater than the list cost consumed so far. One exception applies: a workflow run paused by an interrupt stays paused until a `user.message` asks the agent to continue its runs.